**Three Ways to Ship with the Expo Plugin: Stores, Hosting and Over-the-Air Updates**

The Expo plugin in the Claude plugin marketplace on claude.com is presented as the official set of Expo skills for React Native apps, spanning building, deploying, upgrading and debugging. Three of its skills deliver work to users, and they differ in what they send and where it goes. The listing marks each of the three as a paid EAS service.

| Skill | What it delivers | How it is delivered | Files and commands named |
|---|---|---|---|
| `eas-app-stores` | Expo apps | Built and submitted to the iOS App Store, Google Play Store and TestFlight | `eas.json` build and submit profiles |
| `eas-hosting` | Expo websites and Expo Router API routes | Deployed to EAS Hosting | `eas deploy` |
| `eas-update` | JavaScript and asset updates | Sent over the air (OTA) with EAS Update | `eas update:configure`, expo-updates, EAS CLI |

Of the three, `eas-app-stores` is the one concerned with store submission, and it also handles configuring the build and submit profiles in `eas.json`.

Web output belongs to `eas-hosting`. Its description covers exporting the web bundle, running `eas deploy` for both production and pull request (PR) preview URLs, and managing environment secrets.

The `eas-update` skill covers both configuring and using EAS Update. Its description says to use it when setting up OTA updates or when running `eas update:configure`.